**Q: Advisor tool in batch jobs: does it work, and can I still see what the advisor cost?**

Yes to both. Batch processing on the Claude API supports the advisor tool (beta, type `advisor_20260301`), which lets a lower-cost executor model consult a stronger advisor model during generation. Each batch item reports its own `usage.iterations` array, so you can work out cost item by item.

Read that array rather than the top-level `usage` fields, which count executor tokens only. Entries with `type: "advisor_message"` are billed at the advisor model's rates, and entries with `type: "message"` are billed at the executor model's rates.